Code moved to Amazon Bedrock cannot count on a 200 when output from Claude Opus 5.6 or Claude Sonnet 5.6 never matches its JSON schema. Bedrock answers with a 400, or with an `error` event when streaming. A second situation also ends in that event: a stream on a message thread where part of the tool call has already gone out. Neither outcome means the request was malformed. The output gets thrown away, and the case follows the same recovery path as `stop_reason: "schema_enforcement_failed"`.